Review, fix, approve: these are the stages a GitHub pull request passes through until it is ready to merge, and Anthropic grouped three components to cover them. Code Review had already reached general availability, while PR Steward and Claude Approvals arrived as new agents in public beta. Since November 23, 2026, the three have been offered together under the name Claude Ship.